Jin operates three replicas of a Claude apps gateway, the server that delivers Claude Code policies from `gateway.yaml`. Two had been upgraded and one had not. He renamed his settings blocks to the newer recommended key, redeployed, and the older replica would not start.

The `code` key, which holds a managed policy's Claude Code settings, requires Claude Code v2.1.296 or later on the gateway server. A gateway running an earlier version refuses to start as soon as it finds that key.

The order of operations matters in both directions. Going forward, Jin upgrades every replica first and only then adds `code`. Going backward, if he ever rolls the gateway back to a version before v2.1.296, he first changes `code` back to the legacy `cli` key, which takes the same contents. Each rename must cover every block in one edit, because a file holding both keys also stops the gateway at boot.